A new associate product manager, Wen, has been asked to lead her first monthly look at the team's numbers. She wants to know what order the work happens in before she starts.

The metrics-review skill, part of the Product Management plugin in Anthropic's anthropics/knowledge-work-plugins repository on GitHub, lays out a workflow of five steps for Claude to follow:

1. Gather metrics data, either from a connected analytics tool or from the user.
2. Organize the metrics into a hierarchy, with the single most important metric at the top.
3. Analyze trends in each key metric and look for correlations.
4. Generate the review, including a summary, a scorecard and recommended actions.
5. Follow up with offers of deeper investigation or further documents.

Wen starts the sequence by running `/metrics-review` with a time period such as last month as the argument.